A developer at a real-estate listings platform is connecting its agents, who are paying customers, to a description-writing feature built on the Claude API. He needs a label to send with each agent's requests and plans to build one by joining the agency name to an account number.

With user profiles, he doesn't construct that label. When an organization creates a user profile for an end customer (a customer who uses Claude through its product), Anthropic gives the profile an ID. The ID is opaque: it holds none of the details that the organization provided.

He creates one user profile per agent and sends the ID that Anthropic assigned with every request made for that agent. This lets Anthropic tell the agent's traffic apart from the platform's own usage and from other agents' traffic.